**If I have Claude email a flipbook through the Flipsnack connector, it goes out with our workspace branding, right?**

Right. The Flipsnack connector for Claude can share a flipbook collection by email, and it does so using your Flipsnack workspace's brand settings. Note the condition on which collections qualify: the connector's listing in the Claude marketplace describes email sharing for a published collection. Among the connector's tools is `collection_send_email`. To use the connector at all, you need admin access to a Flipsnack workspace on a paid plan, and you sign in with your Flipsnack account through OAuth.